**Which using directives for Claude message batches in C#?**

*First day with the Claude API, and C# is the language I know. I want to send a batch of requests, but I'm not sure what goes at the top of the file or how to make the client.*

For the Message Batches API in the Anthropic C# SDK, import three SDK namespaces: `Anthropic`, `Anthropic.Models.Messages` and `Anthropic.Models.Messages.Batches`. Then construct the client with a target-typed `new()`.

```csharp
using System;
using System.Linq;
using System.Threading.Tasks;
using Anthropic;
using Anthropic.Models.Messages;
using Anthropic.Models.Messages.Batches;

AnthropicClient client = new();
```

The three `System` lines are standard .NET and support a typical batch program: console output, LINQ filtering of content blocks, and `Task.Delay` while polling. From here, batch calls go through `client.Messages.Batches`.